Browser device simulators, such as the responsive design mode in Chrome DevTools, give a useful approximation of real devices without replicating them perfectly. Anthropic's article "Build responsive web layouts" (October 10, 2025) lists the gaps. Touch targets that look adequate in desktop dev tools often feel cramped on real phones. Notches, dynamic toolbars and soft keyboards change the viewport height and can cause problems that simulators miss entirely. A fixed-position footer that appears fine in Chrome's emulator might cover important content when the iOS Safari address bar expands.